**Same plugin, same account, but it seems to do more in Cowork than when I chat with Claude. Did I install it wrong?**

That difference is normal. A Claude plugin can contain four kinds of components: skills, commands, MCP connectors, and agents. Chat, Cowork, and Claude Code each load the components they support and skip the rest, so one plugin can do more in Cowork than in a chat conversation.

For example, Cowork and Claude Code run a plugin's agents, while chat skips them unless the conversation uses the unified Claude experience, which combines chat and Cowork. Local connectors, which run a program on a machine, don't work in chat either.